If every Claude API request to `claude-fable-5-2` fails with a 400 `invalid_request_error`, the data retention setting is one possible cause. Claude Fable 5.2 needs 30-day retention. Organizations and workspaces under a legacy zero data retention arrangement, called Legacy ZDR, can't use the model without Anthropic's express authorization. Two remedies exist, both best handled ahead of a move from Claude Opus 5.5: turn on 30-day retention for a workspace, or talk to the Anthropic account team.